Claude Enterprise is the only plan that offers MCP tunnels in claude.ai, the feature that adds a private Model Context Protocol (MCP) server as a custom connector. The plan is required but is not enough. Anthropic turns tunnels on for each organization separately, and an organization can use them only once it has been given access through its Anthropic account team. Some compliance configurations also exclude the feature, and the HIPAA configuration is one of them.